Core Maintainers of the Model Context Protocol (MCP), the group that drives overall project direction, are responsible for components that have no dedicated maintainers, such as documentation. Changes to these components follow the standard contribution guidelines and arrive through pull requests. Maintainers handle the reviews, and they escalate any significant change to Core Maintainer review.